**Self-test: spotting risky pairings in Claude Managed Agents (beta)**

*Untrusted input* is text that a person outside your team can write. *Powerful tools* are `bash`, `write`, `edit`, `web_fetch`, `web_search`, MCP and custom tools that write or send data, and any tool using a credential. The risk is that the first can instruct the agent to use the second.

**1. Your own custom tool returns a customer's review text. Is the result trusted?**
No. A custom tool result carrying outside text is untrusted, as are MCP server results, uploads, emails, tickets, repository files, webpages, search results and end-user messages you relay.

**2. An MCP server ships a new delete tool next month. Will the agent have it?**
Under the defaults it will, because an MCP toolset enables everything the server exposes. With `default_config.enabled` set to `false` and tools enabled by name, the addition stays off. Servers the agent does not use should be removed.

**3. An agent reads MCP results and holds an MCP tool that writes. When does that tool need `always_ask`?**
In two cases: its changes are irreversible, or text in a tool result should not be enough to set it off. Either way, enable only the tools required.

**4. Who validates a custom tool's input?**
Your application does, since it runs the tool. It should also limit what the tool can touch.

**5. In a cloud environment, the agent uses `read` on one file from a third-party archive. What else can load?**
`CLAUDE.md` and `AGENTS.md` from that file's directory and its parents, as far up as the sandbox's working directory, can load as instructions. So can files they reference with `@` and a path, five references deep at most and anywhere in the sandbox, such as `@/etc/hosts`. Short of disabling `read`, no setting prevents this, so treat the archive as untrusted input.